The compliance-tracking skill is part of the Operations plugin in Anthropic's GitHub repository anthropics/knowledge-work-plugins, where it is defined in the file `operations/skills/compliance-tracking/SKILL.md`. Its instruction to Claude reads: "Help track compliance requirements, prepare for audits, and maintain regulatory readiness." The Operations plugin is a business operations plugin primarily designed for Cowork, Anthropic's agentic desktop application, and it also works in Claude Code.